**Are self-hosted sandboxes for Claude agents GA yet, at least on some models? And do they work outside the direct Claude API?**

They aren't generally available on any model. Self-hosted sandboxes, the Claude Managed Agents feature that runs tool calls on your own infrastructure, are in beta on every model.

Three platforms offer the beta: the Claude API, Claude Platform on AWS, and Claude Models on Google Cloud (Anthropic managed). Every Claude model available in Managed Agents is supported, and you choose the model on the agent rather than on the environment. Google Cloud has one difference: there you write your own worker, the process that executes tool calls, and it calls the Environments Work endpoints.